A platform engineer's team already uses AI to write features, yet chores such as keeping dependencies current and drafting design documents remain manual. She is curious what an experienced adopter planned to automate next.

Classmethod, a Japanese cloud integrator, laid out its plans for Claude Code, an AI agentic coding tool, in Anthropic's customer story. At that time it intended to expand into development-adjacent tasks such as library updates and detailed design generation, and to explore sub-agents functionality for greater automation.

Two further items were part of its planned technical expansion. One was infrastructure integration for automatic Cloud Run Functions upgrades. The other was improved UI implementation that adheres to design systems. All of these were intentions when the story was written, so the engineer should treat them as a roadmap rather than as reported results.